Claude Certified Architect: Foundations and Claude Certified Architect: Professional are the two architect credentials in Anthropic's Claude Certification Program. The Foundations credential is for solution architects who design and build agent systems with Claude. The Professional credential is the advanced one: it covers integration architecture, governance and evaluation, and it is built for the scale of large enterprises.